A hiking-trail guide app has a prototype that works against the Claude API, and the team now wants production traffic to go through Google Cloud. One developer proposes keeping the prototype code as it is and writing a small wrapper to handle Google sign-in.

The Anthropic-managed offering of Claude Models on Google Cloud already has a dedicated client, `AnthropicGoogleCloud`, available per SDK language. It comes with its own credentials and settings, which the team should use in place of a home-made wrapper. They are described at `https://platform.claude.com/docs/en/build-with-claude/claude-models-on-google-cloud/anthropic-managed.md`.

One check comes before the move: not every feature is supported on this offering. The developer lists the Claude API features that the prototype uses and compares them with the unsupported features named on that page, so that any gap appears before the code is ported.